**Q: Two odd problems with our Zoom Video SDK app on Windows. Sometimes the media state just gets stuck, and separately, things have behaved inconsistently ever since we updated. Where would you start on each?**

The fast decision tree in the Video SDK Windows preflight runbook, from the partner-built Zoom plugin in anthropics/knowledge-work-plugins, covers both symptoms. Stuck media state points to a listener binding or ordering issue, or to a permission or device problem. On ordering, the runbook's lifecycle registers event listeners in the first step, alongside SDK initialization. Inconsistent behavior after an update points to a version mismatch between the wrapper and the native SDK. The runbook also advises re-checking SDK version compatibility before deployment updates.